**How migration work accumulates for older Claude models**

The steps for moving Messages API code to Claude Sonnet 5.6 come in layers. Of the seven starting models with a checklist (Claude Sonnet 5.5, 5, 4.6, 4.5, and 4, plus Claude Haiku 5.5 and 4.5), Claude Sonnet 5.5 needs the fewest steps. The request and tool changes for older models form three layers on top of the shared work.

The first layer covers Claude Sonnet 4.6, Claude Sonnet 4.5, Claude Sonnet 4, and Claude Haiku 4.5. Code written for these models replaces thinking budgets with an effort level, which is set in `output_config.effort`. It drops sampling parameters such as `temperature`, and it exchanges forced tool use for `auto` with strict tools. Stored conversations are replayed through the account that produced them.

The second layer leaves out Claude Sonnet 4.6. For Claude Sonnet 4.5, Claude Sonnet 4, and Claude Haiku 4.5, developers replace assistant prefills, check how their code parses tool input, and remove beta headers that Claude Sonnet 5.6 doesn't need. One nearby step is narrower: replacing the `output_format` parameter is listed for Claude Sonnet 4.5 and Claude Haiku 4.5 only.

The third layer belongs to Claude Sonnet 4, whose steps also cover earlier Sonnet models such as Claude Sonnet 3.7. Its checklist alone includes updating the text editor and code execution tools and handling the context window stop reason.

Computer use sits outside these layers. Any application on an earlier version of the computer use tool moves to the computer use toolset, whichever model it starts from. The last step is also universal: test in a development environment before production traffic changes over.